Repetition is the signal. A person who notices that they have given Claude the same format, the same tone and the same example for one task on two occasions, say for a weekly team update, has found something worth saving. Any task explained to Claude more than once is a good pick, and the way to package those three elements is a Claude Skill.